Developers who want to build AI agents with the Atomic Agents framework can find a plugin made for that purpose in the Claude marketplace. According to its listing, the plugin supplies a comprehensive development workflow for agent building on that framework. It carries the same name as the framework, Atomic Agents, and its page is claude.com/marketplace/plugins/atomic-agents.